**Seeing what each slash command does in the VS Code extension**

*Where's the list of slash commands in Claude Code for VS Code? I want descriptions, and I want to find my skills quickly.*

Use the Slash commands dialog, and type `/help` to open it. Claude Code 2.1.336, released on December 3, 2026, made three improvements to this dialog in the VS Code extension's new look:

- Every command came with a statement of what it does.
- `/skills` put skills at the top of the list.
- `/help` became a way to open the dialog.

For your second goal, `/skills` is the quicker route, since skills are listed first. All three changes were made for the new look, so expect them there.